**Q: My company turned off saved SSH passwords in Claude Desktop, so I assumed mine was wiped. Why does the SSH connection dialog say "Password saved"?**

The password is still stored. A password can be kept after an organization turns saved SSH passwords off, and the dialog now makes that visible. Claude Desktop v18.19841.1 (2026-12-01) changed the SSH connection dialog for Code to show Password saved and Forget whenever a password is saved for the connection, including a password kept in this way.

To delete it, open the dialog for that connection and select Forget.